Both certificate authority (CA) places on a Claude Enterprise MCP tunnel can be in real use, one per cluster or first host. Compare the expiry dates: the install with the expired or earlier-expiring CA goes, and its added hosts go before it. Timing of its return depends on the remaining CA. When that CA must be replaced too, wait until the procedure is finished, since re-adding brings a new CA into the place you freed. When it is fine as is, re-add the install and you are done. This case is called removing one install to make room.